A technical writer is drafting release notes for a desktop tutoring app. He unzips the Zoom toolkit that the developers use and searches it for a list of what changed, but he finds only links.

His download is behaving as described in the macOS Video SDK versioning reference of the partner-built Zoom plugin for Claude. That reference, which examined `zoom-video-sdk-macos-2.5.0.zip`, says the changelog details for the Zoom Video SDK for macOS are hosted externally and that the "package only provides pointer links." It places this point under "Contradictions or drift to watch", its list of things to keep an eye on.

To write his notes, he follows the pointer links out of the package and reads the changelog where it is hosted, since the contents of the zip do not hold the details.